**Setting an upload limit in characters**

An oral-history archive lets volunteers paste interview transcripts for Claude Sonnet 5 to cross-reference. The upload form can count characters and words but not tokens, and the developer needs a rough cap to display.

Claude Sonnet 5 has a context window of 1M tokens. On the current tokenizer, introduced with Claude Opus 4.7, 1M tokens comes to roughly 2.5M Unicode characters or about 555k words. Either number can anchor the form's warning: a 2M-character collection sits under the estimate, while 3M characters exceeds it.

One trap is copying an older rule of thumb. Models from before that tokenizer fit about 750k words in 1M tokens, so a 750k-word cap would admit far more text than Claude Sonnet 5 can hold. Both figures are approximations, so the displayed cap should leave some margin.